**We're approved to offer Enterprise Frontier Safeguards to the customers of our Claude-based product. Where do we begin?**

Begin with the organization setup, which you do once: accept the terms, connect your bucket, and create your workspaces. Every path for offering Enterprise Frontier Safeguards (EFS) to customers, currently a beta, starts there. EFS stores encrypted copies of prompts and responses in a bucket that you or your customer holds.

After that, two answers decide your route. First, can your end users send open-ended prompts and receive open-ended output? Second, who holds the key and bucket, you or the customer? Together they determine whether you onboard customers individually, use one user profile for the whole application, or set up a customer's own bucket and key.